# Troubleshooting: checking tab and telemetry keys in Claude Desktop

**Situation.** A managed Claude Desktop configuration sets tab or telemetry keys, and the result is not what the administrator expected. Three checks are worth making: version, naming form and value.

**Check the version.** Compare the installed release with the one in which each key first shipped.

| MDM key | First release | JSON path |
| - | - | - |
| `otlpDesktopLogLevel` | v1.9255.0 (2026-05-26) | `otlp.desktopLogLevel` |
| `coworkTabEnabled` | v1.9659.0 (2026-05-27) | `coworkSurface.enabled` |
| `chatTabEnabled` | v1.13576.0 (2026-06-16) | `chatSurface.enabled` |
| `chatAdvancedFileAnalysisEnabled` | v1.14271.0 (2026-06-18) | `chatSurface.advancedFileAnalysis` |
| `otlpContentCapture` | v1.15962.0 (2026-06-25) | `otlp.contentCapture` |

A machine on v1.13576.0, for example, is recent enough for the Cowork and Chat tab keys but predates advanced file analysis and content capture.

**Check the naming form.** The MDM name is for plist or registry deployment. Local-file and bootstrap remote configuration use the JSON path. The Chat and Cowork tabs each have their own JSON object with a boolean called `enabled`.

**Check the value.** The desktop telemetry export level is a single enum value: `off`, `error`, `warn`, `info` or `debug`. Content capture is different, because it is an array of categories drawn from `userPrompts`, `assistantResponses`, `toolDetails`, `toolContent` and `rawApiBodies`. Even one category goes in brackets:

```json
{
  "otlp": {
    "desktopLogLevel": "info",
    "contentCapture": ["toolDetails"]
  }
}
```

If the Chat tab or advanced file analysis is absent, confirm that its key is set. Release v1.21459.0 (2026-07-14) made both generally available and stated that both remained opt-in.